The `<use_parallel_tool_calls>` block is the stronger system prompt for parallel tool use (several tool calls in one response) on Claude 4 and later models. It is recommended if the default isn't sufficient. Its full text is:

```text
<use_parallel_tool_calls>
For maximum efficiency, whenever you perform multiple independent operations, invoke all relevant tools simultaneously rather than sequentially. Prioritize calling tools in parallel whenever possible. For example, when reading 3 files, run 3 tool calls in parallel to read all 3 files into context at the same time. When running multiple read-only commands like `ls` or `list_dir`, always run all of the commands in parallel. Err on the side of maximizing parallel tool calls rather than running too many tools sequentially.
</use_parallel_tool_calls>
```